**Q: I need a GUI for my Zoom Video SDK app on Linux. How do Qt and GTK actually differ under the hood?**

The Zoom Video SDK for Linux guide in the partner-built Zoom plugin (in the anthropics/knowledge-work-plugins repository) compares the two frameworks on platform reach, video rendering and threading, among other points.

Qt is cross-platform, covering Windows, Mac and Linux. It draws video with QPainter + QImage and handles threading through Qt signals/slots.

GTK is Linux-focused. Its video rendering uses SDL2 + Cairo, and its threading is built on the Glib main loop.

So QPainter + QImage and signals/slots belong to the Qt route, while SDL2 + Cairo and the Glib main loop belong to the GTK route.